**What counts as "chat" in unified Claude?**

*I'm new to administering Claude Enterprise. Now that chat and Claude Cowork are combined in unified Claude, what does "chat" actually refer to?*

Chat is the back-and-forth that your members already know. A member asks, Claude responds, and the member decides what happens next.

Take budget variances as an example. A member who has already worked out the variances shares them and asks Claude to help draft a summary. That exchange is chat. The other kind of work in unified Claude is agentic work, where Claude runs code or works with files and hands back finished work for review. Both can occur within one conversation.